**I'm fairly new to OpenTelemetry. How do I make Claude calls show up as children of my `checkout` span, and my tool's database spans as children of the tool?**

Nesting depends on where the call happens. Make the Anthropic SDK call while your `checkout` span is still in progress, from inside it, and the SDK's span lands beneath it. If it doesn't, check that your tracer provider (the OpenTelemetry object that creates spans and hands them to your exporter) is set up properly and registered before the call.

For tools run by the SDK's tool runner, Go needs particular care. The tool runner passes a `ctx` to your tool, and the database spans must be started from that `ctx` to nest under the SDK's tool span.